RAG, short for retrieval-augmented generation, is what searching a collection of documents with an LLM usually involves. In its basic form it might be insufficient under two conditions: the documents are large, or precise information retrieval is crucial. For those cases there is an advanced RAG approach named summary indexed documents, in which Claude first summarizes each document concisely and then ranks the summaries by relevance to the query.